**Speed alone does not settle the choice**

A quicker run from a multi-agent Claude team is useful only if the answers still meet your task's needs, so confirm their quality before adopting the quicker setup. Measuring the speed difference takes repetition: give every variant several runs on your own work, then set the wall-clock times side by side. The Claude Cookbook's latency multi-agent notebook (Python, default model `claude-fable-5-1`) names this measurement as the natural next step for its arms, which are no clock, latency pressure through a time-matters sentence, and a latency budget on the clock line.